The Billing page of the Claude Console, located at `platform.claude.com/spending/billing`, is where developers buy credits for the Claude API. The minimum purchase there is $5 USD. Buying credits is one of the ways to get started, since the Claude API has no free tier or self-serve trial and new accounts do not come with free credits.